A screenshot and a written question can both go in, but only text comes back, and on the synchronous Messages API the output stops at 128K tokens. Those are the input, output, and length characteristics of Claude Sonnet 5.6 (`claude-sonnet-5-6`). The 128K ceiling should not be confused with the model's context window, which is a separate and larger figure of 1M tokens.